A Claude Tag Bundle credential (a secret a Bundle holds for an outside service) cannot be switched to another authentication type in an update, since the `type` sent has to match the existing one. Partial changes work for `gcp_service_account_key` and `oauth2_jwt_bearer` credentials, where omitted fields keep their values. With `bearer` and `basic` credentials, what is sent takes the place of the entire object. All of this concerns the `auth` parameter of the beta Update Bundle Credential endpoint in the Claude API, and a changed setting there must come with the secret.